**Q: I wrote my design spec and rebuilt my clinic app with AI for the Claude Academy exercise, and it runs! Am I finished with Part 3?**

Not yet. In the Clinic Wait Time Project, Part 3 exercise of "AI Fluency for Builders", two review steps follow the rebuild.

First, critique the result. Identify where AI nailed it, and where the output is technically correct but experientially flat, meaning it works while the experience of using it falls short.

Second, run a quick accessibility audit and document what AI missed. The course includes this step alongside its warning that AI does not get accessibility right by default, so write down the gaps you find.